**Someone told me the Stripe plugin for Claude can pull up fake card numbers for checking a declined payment. Is that true?**

It is. The Stripe plugin for Claude includes a `/test-cards` command that gives quick access to test card numbers for different scenarios. Declined payments are one of the scenarios its listing names, along with 3D Secure and fraud testing. The listing in the Claude plugin marketplace on claude.com describes these test card references as organized by scenario and counts them among the plugin's key features, so you look a number up by the situation you want to test.